Writing a zero data retention (ZDR) eligibility mark to a Claude API user profile, and reading it back later by retrieving the profile, both use the same `anthropic-beta` value. The update must carry no beta beginning with `user-profiles-`, and SDK or CLI users supply the value themselves when calling the beta method. A successful update returns the mark in `policy_attestations`. The value to send is `platform-efs-attestation-2026-11-05`.